`except anthropic.APITimeoutError` is the clause that catches a timed-out Claude API request in the Anthropic Python SDK. The SDK raises this exception on timeout. Timeouts also fall under automatic retry, and `max_retries`, which defaults to 2, determines how many retries take place.

```python
import anthropic

client = anthropic.Anthropic(timeout=20.0)
try:
    client.messages.create(
        model="claude-opus-5-6",
        max_tokens=1024,
        messages=[{"role": "user", "content": "Hello"}],
    )
except anthropic.APITimeoutError:
    print("The request timed out")
```